Logs from an interactive fiction game show something that looks contradictory. One turn reports that the message history changed, yet most of its input was still read from cache. The developer is using cache diagnostics on Claude's Messages API, which compares a request against the one identified by `diagnostics.previous_message_id`, and here it returned a `cache_miss_reason` of type `messages_changed` with a high `usage.cache_read_input_tokens`.

This pairing of a `*_changed` type with high cache reads is rare, and both signals are correct. The change happened late in the prompt, while an earlier `cache_control` breakpoint, a marker for cached content, still hit. The issue is worth fixing but has low impact. For `messages_changed`, the developer should append to history without editing it and echo assistant `content` and tool results back verbatim.